**Go: a 400 on a fallback retry gets one tokenless repeat**

When Go code makes a non-streaming Claude call, gets a refusal, and the retry fails with a 400, the SDK repeats that retry a single time without the credit token, as long as it had one. Apart from that repeat, retry errors are raised. The beta component responsible lives in the `betafallback` package, where `betafallback.WithBetaFallbackState(state)` passes along a state value:

```go
state := &betafallback.BetaFallbackState{}
```

The middleware itself is `betafallback.BetaRefusalFallbackMiddleware()`.